An archivist at a local history society passes Claude links to scanned parish maps and letters. One request keeps failing, and she wonders whether her script should simply try again every few minutes until it works.

Repeating the call is the wrong response here. The Claude Messages API answered with HTTP 400 and the error code `media_download_failed`, which means that one or more images or documents in the request could not be downloaded from their URLs, and that trying again is not expected to help.

The error's `paths` points to each block that failed. For every one of them she has three choices: fix the URL, send the content another way, or remove the block. Once the request has been changed in one of these ways, she retries it.